# How to search for savings with the Claude API skill in Claude Code

The Claude API skill has two commands that automate cost optimization. Run them in this order.

**Step 1: apply the levers.** In Claude Code, run:

```text
/claude-api cost-optimize
```

The command profiles where your tokens go and applies cost levers in order, caching first. Anthropic's recommended sequence begins with prompt caching, the 1-hour cache duration, input trimming, tool search, data files through code execution and the Batch API. A prompt audit, model upgrade, lower effort, re-running failures, shorter answers and a higher `max_tokens` follow. Advisor, orchestrator and fast mode come last.

**Step 2: prepare the evaluation.** Set aside a held-out split of tasks that the search never reads. Adoption is judged there, which catches changes that fit only the tasks the search saw. Also repeat the baseline before the first change. Identical runs differed by several tasks in Anthropic's measurements, and the repeats give the adoption gate, the check that accepts a change, a noise bar.

**Step 3: search.** From the directory that holds your evaluation, run:

```text
/claude-api hillclimb
```

**What to expect.** Anthropic measured these commands on the tau2-bench retail benchmark, using earlier models. The cache breakpoints from `cost-optimize` reduced cost per task, and the pass rate dropped by less than the spread of identical runs.

One search began from Claude Opus 5 and found Claude Sonnet 5 at `low` effort, 61% cheaper and within 2 points. Effort and model changes produced those savings, while its prompt edits gave no durable gain. The pass rate finished below the stricter floor the search used for its own verdicts. A second search, begun from the lower-cost model at its default effort, kept no changes.